On Claude Platform, you may want to save just the **Sealed Safety Data storage** setting for an Enterprise Frontier Safeguards (beta) workspace, for example when Anthropic refuses your Amazon S3 bucket for Transcripts and Safety Cases. The needed option isn't always shown, and your Anthropic account team is the contact when it's absent. Where available, set **Safety Case and Transcript storage** to **Not copied to your storage**.